**Is there a catch to async tools?**

*Async tools in Claude Managed Agents look like a pure win to me, since the agent keeps working while tool calls run. Why wouldn't I treat them as free?*

They come with three trade-offs. First, they change how your client must answer tool calls, so client logic designed for an agent that halts at each call has to be adapted. Second, approvals get narrower: when a call waits for a person to allow or deny it, the approval holds only that one call, and the rest of the agent carries on. Third, async tools can add runtime and token cost. Weigh all three before you create a session with them enabled.